During a setup session with no way to look things up online, an operations analyst asks Claude for the address of a connection her software vendor might offer. The system is not in the plugin's list of known systems.

The `onboarding` skill of Claude for Manufacturing says web search is commonly unavailable in Cowork and in scheduled runs. In that case its connector options step tells Claude to say that search is not available and to give this answer: "not in our registry — check your vendor's docs for an MCP server". Answering from memory is forbidden, on the grounds that "a URL recalled rather than found is an invented one." The analyst gets no address from the session, and her next move is to look in the vendor's documentation herself.